**How teams test production agents built on the Agent SDK**

Pair each test prompt with the behavior expected from it, run the whole list, and let a model judge what the agent produced. Most teams shipping production agents on the Claude Agent SDK assemble this (prompt, expected_behavior) setup on their own, Anthropic's Python Agent SDK workshop reports. They do so because the SDK does not yet ship the piece that would handle it, a built-in eval harness.